**Changing Claude Code effort for the current session only**

A temporary effort change that leaves your saved default alone can happen at three points. At startup, pass a level name to the `--effort` flag, as in `claude --effort low`. While typing a prompt, step to the next higher level with `Shift+Up` or the next lower one with `Shift+Down`, provided your version and connection support the shortcuts (a Claude apps gateway does not). From a phone or browser connected through Remote Control, use the effort control, available in Claude Code v2.1.234 or later.